**Q: We route Claude Code through our own LLM gateway. Is there a setting that has developers log in to it with their work accounts?**

Yes. The Claude Code setting `inferenceIdpOidc` has developers sign in to your organization's LLM gateway with their company accounts. It is one of the authentication and provider settings.

It works only in managed settings, which means the configuration that your organization deploys. Individual developers can't enable it by editing `~/.claude/settings.json`, and it has no place in a project's `.claude/settings.json` or `.claude/settings.local.json`. Whoever maintains your managed settings for Claude Code needs to add the key there.